A nursing student on Claude's Pro plan has started reviewing anatomy aloud with Claude while doing chores. She talks for long stretches and guesses that spoken sessions are separate from her typed chats, a kind of extra allowance that leaves her normal usage untouched.

That guess is wrong. In voice mode, the beta feature for speaking to Claude and hearing its replies, voice conversations count toward the regular usage limits of the user's subscription plan. Her spoken review sessions count toward the same Pro limits as the rest of her Claude use.

The rule holds for every plan that offers voice mode: Free, Pro, Max, Team, and Enterprise. In a week when she also needs Claude for written assignments, she should plan her study time with both the spoken and the typed conversations in mind.